Rendering a video clip through a custom tool can take long enough that an agent on the Claude API would sit idle if the application replied only once rendering finished. The application can instead respond to that call straight away, leave the render executing, and let Claude proceed with the rest of the task in the meantime. Answering at once while the slow custom tool runs on is what async tools provide.